An invoice-parsing tool built on Claude scores 94 out of 100 on its eval, and the team would ship any change worth 3 points. Their noise floor, the paired-difference confidence interval half-width at the current cases times reps, comes out at 5 points.

Headroom here is 6 points (ceiling minus baseline), which clears the noise floor, but the 3-point improvement they care about does not. When the noise floor is larger than either the headroom or the smallest improvement worth acting on, a hill-climbing loop of repeated edits and eval runs cannot show a real in-scope win, however good the edits are. The team should learn this before the first round instead of after five. Three remedies exist, all applied before the loop starts: run more reps, add more cases, or switch to a finer-grained metric.